**Why an external Zoom participant's email may be missing**

An external participant's email address will not show in Zoom API data unless it came in by a recognized route. The participant can have typed it in while registering. The host can have supplied it, whether by calendar integration, authentication exception or breakout room assignment. For webinars, it can have arrived in an imported CSV of panelists or attendees. These conditions are the Email Address Display Rules in the API Architecture guide of the partner-built Zoom plugin in anthropics/knowledge-work-plugins.